An online furniture store runs an agent that writes product descriptions. Its developer wanted model replies delivered whole, so he changed how the server reaches the model. After the change, the server no longer starts. The rest of the configuration is untouched, and it still contains `inference.model_fallback`.

The store uses self-hosted Claude Managed Agents, and the developer moved from another provider to the `gateway` provider, which sends calls to a model gateway, a service between the server and the model. The `gateway` provider doesn't accept every setting, and a leftover setting that it rejects keeps the server from starting. `inference.model_fallback` is one such setting.

Remove that setting and any others that `gateway` doesn't accept before switching providers. To finish turning off streaming, set `inference.gateway.streaming` to `false` and apply the change, with gateway and proxy read timeouts already matching `limits.model_call_timeout`.